The `frontmatter` object in a skill entry is bound by two consistency rules in SEP-2640, the Final MCP Skills Extension proposal created 2026-04-23. First, its content MUST be identical to the YAML frontmatter of the `SKILL.md` file it describes. Second, the final `<skill-path>` segment of the entry's `uri` MUST equal `frontmatter.name`. The entry below meets the second rule because its skill path ends in `refunds`.

```json
"uri": "skill://acme/billing/refunds/SKILL.md",
"frontmatter": {
  "name": "refunds",
  "description": "Process customer refund requests per company policy",
  "license": "Apache-2.0"
}
```